A systems administrator wants to rank the company's connected tools by how many write calls Claude made to them. His request for June works, but the same request for the whole of May fails with a 400.

On the Claude API's beta Get Connector Usage endpoint, `order_by` accepts `connector_name` (the default), `distinct_user_count`, `read_call_count`, `unclassified_call_count` and `write_call_count`. Any other value returns 400. The three call-count sorts also return 400 when the requested dates include a day before 2026-05-29, which explains the May failure. His range must begin on or after that day:

```
GET /v1/organizations/analytics/connectors?starting_date=2026-05-29&order_by=write_call_count
```

That date limit does not list `distinct_user_count`, so he can rank all of May by users instead. The endpoint needs a Claude Enterprise plan and a `read:analytics` API key.